**Removing a vault credential with AWS keys**

A vault credential can be deleted with a SigV4-signed curl call that authenticates with AWS keys. The key pair goes in `--user`, the session token in `x-amz-security-token`, and the workspace ID in `anthropic-workspace-id`:

```bash
curl https://aws-external-anthropic.$AWS_REGION.api.aws/v1/vaults/$VAULT_ID/credentials/$CREDENTIAL_ID \
    -X DELETE \
    -H 'anthropic-version: 2026-10-21' \
    -H 'anthropic-beta: managed-agents-2026-04-01' \
    --aws-sigv4 "aws:amz:$AWS_REGION:aws-external-anthropic" \
    --user "$AWS_ACCESS_KEY_ID:$AWS_SECRET_ACCESS_KEY" \
    -H "x-amz-security-token: $AWS_SESSION_TOKEN" \
    -H "anthropic-workspace-id: $ANTHROPIC_AWS_WORKSPACE_ID"
```

That form of the request is the beta Delete a Credential endpoint as called on Claude Platform on AWS.